**Our tunnel client logs `relay authenticated`, so the domain and certificate must be right. Can I mark the Claude Enterprise MCP tunnel setup as finished?**

Not yet. That line in the `tunnel-client` log tells you that Anthropic accepted the tunnel's connect token. It isn't evidence that the tunnel domain or the server certificate is correct.

The one test that proves both is a real tool call through a connector. Once an Owner has added the custom connector for your MCP server, have a member of your organization click **Connect** on it in claude.ai, sign in, and ask Claude to use one of its tools. On Kubernetes, the `mcp-proxy` log should then show `request completed` with status `200` or `202` for that call.